**The `messages` array after a client tool call on the Claude API**

`messages` grows by two entries once Claude has called a client tool, which is a tool that your code runs. First take `name`, `id` and `input` from each `tool_use` block and run the matching tool. The new request then adds an `assistant` message with the response's `content` unchanged, followed by a `user` message with a `tool_result` for each `tool_use` block. In Python:

```python
tool_results = [
    {"type": "tool_result", "tool_use_id": block.id, "content": "15 degrees"}
    for block in response.content
    if block.type == "tool_use"
]
messages = [
    {"role": "user", "content": "What's the weather in Paris?"},
    {"role": "assistant", "content": response.content},
    {"role": "user", "content": tool_results},
]
```